The owner of a small design agency wants only part of her Google-hosted setup moved to Amazon and has a firm spending limit. She worries that an automated tool will produce a plan without ever asking about either.

The Migration to AWS plugin, listed in the Claude plugin marketplace on claude.com, works interactively. Its listing says it guides the user through each phase of the move from Google Cloud Platform (GCP) to Amazon Web Services (AWS): Discover, Clarify, Design, Estimate and Execute. Before producing architecture mappings and cost estimates, it asks clarifying questions on three subjects: scope, compliance and budget. The scope questions are where she can say which part should move, and the budget questions are where her limit comes up. She starts by pointing the plugin at the project with her Terraform (`.tf`) files and prompting, "Move off Google Cloud".